**Q: What text does the Claude + LlamaIndex routing demo search over, and how does it read it in?**

The Claude Cookbook RouterQueryEngine notebook (March 1, 2024) works with Paul Graham's essay "What I Worked On". It first downloads the essay to `data/paul_graham/paul_graham_essay.txt`, then loads it from that local folder with LlamaIndex's `SimpleDirectoryReader` in Python:

```python
from llama_index.core import SimpleDirectoryReader
documents = SimpleDirectoryReader("data/paul_graham").load_data()
```

Note that the reader is given the folder path, `data/paul_graham`, and not the name of the text file. The `documents` returned by `load_data()` are what the notebook then uses to build both of its indices.